A recipe-suggestion app has been trading its identity provider's JWT for Claude API tokens without ever saying which workspace it belongs to. The team is about to let the same access rule cover a second workspace for experiments, and a developer asks whether the app's configuration must change.

It must. In Workload Identity Federation (WIF), the federation rule evaluated during the exchange can be enabled for one workspace, several, or all. When the request to `POST /v1/oauth/token` omits `workspace_id`, the server selects the rule's sole enabled workspace, which is why the app worked so far. Once the rule is enabled for all workspaces or for more than one, the field is required.

The value is a tagged ID beginning `wrkspc_`. With the Anthropic SDK, the developer supplies it through an environment variable:

```bash
export ANTHROPIC_WORKSPACE_ID="wrkspc_..."
```